`group_created` and `group_deleted` are Compliance API activity types for a group being created or deleted, whether by an RBAC admin or by SCIM provisioning. `group_member_added` means one or more members were added to a group. Two further types in `GET /v1/compliance/activities` log reads by an admin: `group_list_viewed` for viewing the list of RBAC groups, and `group_member_list_viewed` for viewing the members of an RBAC group.